**Q: My app runs the TypeScript Claude Agent SDK on a third-party provider and never sets a permission mode. Sessions used to start in auto mode. After upgrading they don't. Bug?**

That change was deliberate. Version 0.3.302 of the TypeScript Claude Agent SDK changed what an omitted `permissionMode` does: the session starts in `default` mode on third-party providers, with telemetry off, or on a fresh install. You probably remember the behavior from 0.3.286, which left an omitted `permissionMode` to Claude Code and started sessions in auto mode on third-party providers or with telemetry off.

To keep auto mode on 0.3.302, set the option explicitly:

```ts
permissionMode: 'auto'
```